Reading analytics across all the organizations in a Claude for Government tenant can be done with a single key. Since the Dec 17, 2026 changelog announcement, tenant admins have been able to create one, as long as they are at eligible customers. The capability is in beta, and the key is called the tenant usage key.